A consultant looks at two tiny helper agents, one that looks up purchases and one that tracks parcels, and asks whether joining them first is a wasted step when both will end up inside the main agent. The as-tool plan for the support-desk example in Anthropic's single-agent-loop-kit (audit date 2026-10-09) weighed this for `orders` and `shipping`. Its default was to merge them into one subagent, which it expected to fold later. It noted that both agents are thin, with 60 and 80 tokens of prompt and read-only tools. For that reason, folding the pair in one change without merging first is a fair alternative. The shortcut saves one eval run. It costs the safety of a step in which the main agent does not change.